**Symlinks for shared plugin server files**

A symlink is the way for several Claude Code plugins in the same marketplace to use one MCP or LSP server file. Link the shared file into each plugin, and make each link comply with the marketplace symlink rules. Reaching the file through a `..` path does not work: Claude Code reports `path not read`, leaves the file unread, and loads the plugin without the servers that file defines.